**Compaction loses detail in a controlled way**

Compaction on the Claude API replaces earlier turns of a conversation with a summary, which makes it lossy: some specifics do not survive. The loss is controlled rather than arbitrary, because the summarizer prompt determines what is kept. That holds whether the default prompt is used or the builder supplies a custom one. In the Claude Cookbook demo of March 20, 2026, one compaction reduced the prior conversation to a summary of about 2,839 tokens.